At a university computing cluster, home directories are mounted on demand, and a Linux systems administrator wanted Claude Code to stop probing the mount root at launch. Her `/home` is an autofs map, a directory whose entries the automounter attaches when they are looked up. Claude Code 2.1.323, released on November 12, 2026, improved start-up for this layout: when `/home` is an autofs map, Claude Code no longer looks up files in `/home` itself. For her main cluster, updating to that version is the step to take. A second lab mounts homes under a deeper path such as `/export/home`. That case needs the `CLAUDE_CODE_AUTOMOUNT_ROOTS` environment variable, which should be set whenever a map root sits deeper than one folder below `/`.